An account executive has several Apollo.io campaigns with similar names, left over from earlier quarters. He worries that a loosely typed name will send new leads into the wrong one.

The `sequence-load` skill in the Apollo plugin for Claude Code and Cowork has a rule for that case. In its second step it looks up the target sequence, Apollo's outreach campaign, with the tool `mcp__claude_ai_Apollo_MCP__apollo_emailer_campaigns_search`, setting `q_name` to the sequence name from his input. If the search finds no match, or finds multiple matches, the skill tells Claude to show all available sequences and ask him to pick one. The table has these columns:

```
| Name | ID | Status |
```

The choice is therefore his whenever the name is ambiguous or misspelled badly enough to miss. He can compare the names, IDs and statuses, answer with the right sequence, and the flow moves on to the sending account.